A systems administrator on a Linux workstation reads instructions written largely for Mac users and wonders whether she really has to route every command through a helper container.

She does not. In Anthropic's openshell-policy quickstart, the ops container exists because a Mac cannot reach the network of Docker Desktop's Linux VM, where the containerized NVIDIA OpenShell gateway runs. On Linux the host shares the gateway's network, so the ops container is optional.

Two conditions apply. The OpenShell CLI and the prover (OpenShell's policy solver) must be installed on the host. And this variable must be set:

```sh
XDG_CONFIG_HOME=$PWD/state/openshell/config
```

It lets the CLI and agentpolicy, the quickstart's own tooling, find the gateway that `make gateway-up` registered. With both in place, she runs the `make` targets as they are, without the `scripts/ops` prefix.